**Rubric principle: make each criterion checkable**

"Make each criterion checkable" is a rule for rubrics in Outcomes, the Claude Managed Agents (beta) feature in which a grader agent checks a writer agent's deliverable. The rubric should always be more specific than the task given to the writer. For a brief on EV fast-charging economics, the task lists "named-operator economics." The rubric narrows that to a GAAP net loss taken from a 10-K or 10-Q and cited to the filing on sec.gov.